**Questions and answers: what the Zoom Plugin covers**

The Zoom Plugin is a partner-built Claude plugin for Zoom developers, found in the `anthropics/knowledge-work-plugins` repository on GitHub. Its workflows are `SKILL.md` files kept under `skills/`.

**Does it help before any code is written?**
Yes. One of its primary capabilities is selecting the Zoom surface that fits a use case, and another is planning the integration itself.

**Which technologies does the planning span?**
Five are named: REST APIs, SDKs, webhooks, OAuth and MCP.

**What kinds of implementation can it help build?**
Its stated build scope is focused Zoom implementations. Meetings and bots are on the list, as are chat, phone, contact center and virtual agent workflows.

**Is it limited to meetings?**
No. Four of the six workflow types, namely chat, phone, contact center and virtual agent, are listed separately from meetings and bots.

**What happens when an integration breaks?**
Debugging broken Zoom integrations is a primary capability with its own entry skill. `skills/debug-zoom/SKILL.md` works by isolating which layer of the integration is failing.

**Where is the detailed product information?**
Deep reference material specific to Zoom products is provided under `skills/`, in the same tree as the workflows. The plugin's README describes the aim as routing to the right Zoom references "without making the user read the whole doc tree first."